# Worked example: reading `inference_data_privacy` for chosen Workspaces

An engineer using the Anthropic Terraform provider wants to print the `inference_data_privacy` attribute of a few known Workspaces. That attribute reports where a Workspace's retained inference data and transcript copies go, and whether Anthropic's human review applies. The provider is in public beta, and its `anthropic_beta_workspaces` data source returns Workspaces in the read-only list `items`. All six of its arguments (`betas`, `ids`, `include_archived`, `include_default`, `max_items`, `user_profile_ids`) are optional, and this configuration uses three.

```hcl
terraform {
  required_providers {
    anthropic = {
      source = "anthropics/anthropic"
    }
  }
}

variable "workspace_ids" {
  type = list(string)
}

data "anthropic_beta_workspaces" "chosen" {
  ids              = var.workspace_ids
  include_archived = true
  betas            = ["efs-2026-10-01"]
}

output "privacy" {
  value = { for w in data.anthropic_beta_workspaces.chosen.items : w.name => w.inference_data_privacy }
}
```

**Why `betas` is set.** Terraform reads `inference_data_privacy` only when `efs-2026-10-01` is in `betas`. Values listed on the data source are sent in the `anthropic-beta` header in addition to the provider's `betas`.

**What `ids` does.** The list may hold up to 100 IDs, and only Workspaces with those IDs are returned. Passing an empty list yields no matches. An ID belonging to a Workspace that the caller can't list is left out of the result. Because `include_archived` and `include_default` continue to apply alongside `ids`, the example sets `include_archived = true` so that an archived Workspace in the list is included.

**What comes back.** The nested `safeguards_storage` attribute is included even for an organization that doesn't have External Storage enabled. The other nested attributes, `human_review` and `transcripts_storage`, each carry a value only if the corresponding feature is enabled.